**Before and after: upgrading a plain Claude call in C# to expose its headers**

An ordinary call in the Anthropic C# SDK hands back the message object directly:

```csharp
var message = await client.Messages.Create(new MessageCreateParams
{
    Model = "claude-opus-5-6",
    MaxTokens = 1024,
    Messages = [new UserMessageParam { Content = "Hello" }],
});
```

To print the request id and a rate limit figure as well, the call is rewritten to return the HTTP response:

```csharp
using var response = await client.WithRawResponse.Messages.Create(new MessageCreateParams
{
    Model = "claude-opus-5-6",
    MaxTokens = 1024,
    Messages = [new UserMessageParam { Content = "Hello" }],
});

Console.WriteLine(response.RequestID);
if (response.TryGetHeaderValues("anthropic-ratelimit-requests-remaining", out var values))
{
    Console.WriteLine(string.Join(", ", values));
}

Message message = await response.Deserialize();
```

Four edits separate the two versions.

First, `WithRawResponse` is inserted straight after `client`, ahead of `Messages`. The parameters stay the same, but the result is now the HTTP response, held in a `using var` declaration.

Second, the request id comes from the response's `RequestID` property.

Third, a header is fetched by name with `TryGetHeaderValues`. The call serves as the condition of an `if`, and its `out` parameter receives the values, which `string.Join` merges into one line. Rate limit headers from the Claude API all follow the pattern `anthropic-ratelimit-*`, and `anthropic-ratelimit-requests-remaining` is the one read here.

Fourth, the typed `Message` no longer arrives automatically. Awaiting `response.Deserialize()` produces it, after which code that used `message`, such as a line printing `message.ID`, continues to work with the usual object.